Anthropic verifies the identity of some developers who publish plugins in the Claude marketplace, and plugins from those developers are shown with the "Verified" developer tier. One plugin with that tier is the time-tracking plugin for Toggl Track, which handles timers, logged hours and weekly summaries and is listed as Toggl Time Tracker.